Application Default Credentials come last in the credential order of the SDK client for Claude Models on Google Cloud (Anthropic managed). The client stops at the first credential it finds:

1. A token provider (a function or token source returning an access token) passed at client creation
2. A Google credentials object passed at client creation, an option the Go SDK lacks
3. Application Default Credentials

In Python, the first two are `token_provider` and `credentials`.